**`tool_use` and `server_tool_use` look like the same thing in Claude API responses. Are they?**

They point in different directions. A `tool_use` block is a request to you: run this client tool and send back a `tool_result`. A `server_tool_use` block concerns a server-executed tool such as `web_fetch` or `code_execution`, and it shows what ran and what came back.

Usually the server tool's execution is already complete when you see the response, so you enable the tool and read the final answer. There are two main exceptions. One is a paused loop, reported with the stop reason `pause_turn`. The other is a turn in which Claude also calls a client tool. In those cases, don't assume the server tool's work is done.